When building a request that deletes a Claude project through Anthropic's Compliance API, there is one documented string header that can be left out and one that carries no optional marking. The one that may be omitted is `x-api-key`; the other is `anthropic-version`. These two make up the documented header list for Delete project, which is reached at `DELETE /v1/compliance/apps/projects/{project_id}`.